**What Markifact's Google Merchant Center MCP does**

Markifact's Google Merchant Center MCP is the integration described in the Claude marketplace listing for the Google Merchant Center by Markifact plugin. According to that listing, the MCP finds disapproved products and updates products, promotions and shipping. It also reports on product performance, price benchmarks and best sellers. The listing attaches one condition to the updates, stated as "Every change waits for your approval."